**Direction instead of a figure**

A line like "you're looking at around USD 1,400 a month" binds a business owner, because the prospect will treat an emailed figure as a commitment. The real price turns on access, unit age and what the crew finds, none of which a model can see. A safer draft says "it depends on unit age and access, but for a portfolio that size it usually lands cheaper than per-building contracts." Any draft containing a price is flagged in the owner's digest ahead of approval. Claude gets this guidance from speed-to-lead, a skill in Anthropic's Small Business plugin.